**Q: When a role's permission row has resource type `organization`, what kinds of values can `action` hold?**

Three kinds. For `organization` resources returned by the Claude API's List RBAC Role Permissions endpoint (beta, available only to Claude Enterprise organizations), `action` can be a product-feature entitlement, such as `chat`. It can also be an admin-panel permission entitlement, whose name matches the pattern `permission_*`. The third possibility is a blanket capability-access mode, either `capability_access_all` or `capability_access_all_ga`, where a single row stands for many product-feature entitlements at once. When sorting rows, you can recognize admin-panel entitlements by the `permission_` prefix and the blanket modes by those two exact names.